`artifact-style.md` holds the binding rule on Microsoft 365 (M365) access for the Claude for Manufacturing plugin. It reads: "Microsoft 365 is read-only by default. Write access is an admin opt-in and Teams has no write path at all. No skill may assume it can post a message or write a file back into M365." The plugin's command-center rules treat this as a platform constraint that overrides any skill wording suggesting a write.